A student who wants an overview before starting Claude Academy's course on using AI well can find one at the very beginning. The opening lesson previews the topics ahead and makes the case that fluency with AI is an essential skill for students. Its title is "Welcome to AI Fluency for students", and it is lesson 1 of the course named AI Fluency for Students.